Twice a year, a university's lab-scheduling team purges shelved resources from Claude Managed Agents. Its inventory service stops listening for anything it has marked as shelved, so purged items linger in the inventory. For the items it does track, the handler crashes while looking them up.

Archiving is not the last webhook a resource can send. `environment.deleted` and `memory_store.deleted` fire even when the environment or memory store was already archived, so keep handling those types for archived rows.

The crash comes from fetching. The usual pattern is to fetch the resource named in the thin payload, but after these deletions there is no object left. The same holds for `agent.deleted` and `deployment.deleted`. Treat each of these events as final: remove the row using the payload's ID and return a 2xx. Arrival order is not guaranteed, so a `.deleted` can precede the `.archived` for the same resource.